**A half-registered Claude package blocks a new Windows install**

After an unfinished install or update of Claude Desktop for Windows, the old package can stay partly registered, so Windows can't register the new one. A restart often completes the pending removal; the next step is the current installer, run elevated. Its automatic repair deletes local app data (settings, saved sign-in, files kept only inside Cowork) but spares chat history and the user's own folders. A repeat failure goes to Support with `ClaudeSetup.log` from the user's Temp folder, and IT recovers the device in system context. The error text is "Installation failed: AddPackage failed with HRESULT 0x80073CF6."